How much extra does it cost to catch more bugs? A product manager for a mobile banking app's code-scanning tool asks this after Claude Opus 5.5 at `high` effort missed a few flaws.

Anthropic's internal defect-search benchmark gives a reference point for Claude Fable 5.2, the frontier model, running alone. Across effort levels from `low` to `high`, it scored 1.6 to 5.9 points higher than Claude Opus 5.5 alone at `high`, for 1.5 to 2.4 times the cost. It also scored 3.2 to 7.5 points higher than with Claude Sonnet 5.5 subagents (lower-cost workers that take delegated parts of the job), for 2.2 to 3.4 times the cost.

The higher scores came at a higher price in both comparisons. The team should price Fable 5.2 alone at `low` effort first, plot score against spend on its own code, and remember that these figures reflect list prices at the time of measurement.